**Do I replace `httpx` everywhere after upgrading the Anthropic Python SDK?**

*A colleague says `anthropic` 1.x dropped `httpx`, so I was about to rename every import in our repo. We also use `httpx` to call a weather service and our own backend.*

Don't do the blanket rename. The `anthropic` Python SDK 1.x did move its HTTP layer from `httpx` to `httpx2`, the maintained, API-compatible fork, but the move only concerns `httpx` objects that your code hands to the SDK.

Search for `import httpx` and `from httpx`, then check each module for objects that get passed to the Anthropic SDK. Those modules may need changes. Your weather and backend calls are unrelated uses of the library and stay as written, and `httpx` stays in your declared dependencies for them.